`VectorIndex()` creates the vector store in step 3 of the retrieval-augmented generation (RAG) implementation in Claude Academy's course "Building with the Claude API". Its `add_vector` method takes an embedding (the numbers that represent a chunk of text) and a dictionary that holds the chunk's text under the key `"content"`. The Python loop pairs each embedding with its chunk through `zip`:

```python
store = VectorIndex()

for embedding, chunk in zip(embeddings, chunks):
    store.add_vector(embedding, {"content": chunk})
```